**Q: Who draws the expand and close buttons for a full screen MCP App, me or Claude?**

The work is split. Your MCP App supplies its own fullscreen button. The close button is Claude's and shows up in the native header bar.

There is one addition on web and desktop. Where the side panel is available (the placement that holds an app open beside the conversation), Claude displays its own expand button above an inline app that supports the `fullscreen` display mode. The side panel isn't present in every organization or conversation, so you can't count on Claude's expand button being there, and your app should still include its own fullscreen button.